**Q: The web pages Claude Code builds for me run, but honestly they don't look great, and I'm tired of describing what's off. How do I let it see the result?**

Install the Claude Code Chrome extension, which is the recommended tool for frontend work. It lets Claude use a browser, so it can iterate until the site looks right. Think of Claude like any other engineer: someone asked to build a website without access to a browser probably won't produce a good-looking one, but with a browser they will keep refining it. The Claude Code team uses the extension every time they work on web code. It is available for Chrome or Edge at code.claude.com/docs/en/chrome.